A stock-photo marketplace has Claude write search keywords from contributors' image descriptions. The developer needs budget approval to test a new prompt on 400 descriptions and plans to eyeball the token count of a typical one.

Token guesses like that are routinely off by 3-10×. For an eval of a Claude app (a run over a set of inputs with each output graded), the `/claude-api build-eval` workflow grounds the cost estimate in at least one measured run:

1. Run a real pilot case, after the eval's owner has given an explicit OK for the paid call.
2. Read the `usage` from that run.
3. Multiply up to the 400 cases.

Surveying the marketplace's historical logs does not replace step 1. The figure to multiply comes from the pilot itself.